# Briefing for an engineering manager: what adopting multiagent Managed Agents involves

**What the feature offers.** Multiagent orchestration in Claude Managed Agents lets one agent coordinate others within a single session. Parallel agents with isolated contexts help raise output quality on complex work, and they can shorten time to completion as well.

**A lighter alternative.** Some tasks are better kept with one agent. For those, the session's primary thread can consult an advisor model mid-turn at key moments, such as planning or a final review, and continue doing the work itself. Other threads have no access to the advisor. Consultations are charged at the advisor model's rates.

**Maturity and platforms.** The feature is in beta everywhere it runs: Claude API, Amazon Bedrock, Claude Platform on AWS and Claude Models on Google Cloud (Anthropic managed). The beta header is `managed-agents-2026-04-01`. On Amazon Bedrock, advisor models and the `multiagent_20261001` type are missing, and the agent's `multiagent` block takes only `coordinator`.

**Data handling.** A session is a stateful resource whose transcript stays until you delete it. ZDR (zero data retention) eligibility is limited to self-hosted Managed Agents under Legacy ZDR.

**Supported models.**

| Family | Model IDs |
| --- | --- |
| Fable | `claude-fable-5-2`, `claude-fable-5-1`, `claude-fable-5` |
| Mythos | `claude-mythos-5-2`, `claude-mythos-5-1`, `claude-mythos-5`, `claude-mythos-preview` |
| Opus | `claude-opus-5-6`, `claude-opus-5-5`, `claude-opus-5`, `claude-opus-4-8`, `claude-opus-4-7`, `claude-opus-4-6`, `claude-opus-4-5-20251101` |
| Sonnet | `claude-sonnet-5-6`, `claude-sonnet-5-5`, `claude-sonnet-5`, `claude-sonnet-4-6` |
| Haiku | `claude-haiku-5-5`, `claude-haiku-4-5-20251001` |